When an RBAC Role lets members run a Connector's tools without approving each call, the beta Claude Connectors API (Claude Enterprise only) reports `allow`; when members must approve tool calls, it reports `ask`. A role that grants some tools one by one shows `custom`, and a role with no grant for the connector shows `blocked`. If the role's grants were not read, the value is `unknown`, which must not be treated as a block. All five appear in the `permission` field returned by List Connector RBAC Roles.